After a quick cURL test, a developer on a travel-itinerary service left her access token exported in a shared startup profile for convenience. Now other processes that were configured to authenticate through their workload identity are picking up that token.

The cause is precedence. `ANTHROPIC_AUTH_TOKEN`, the environment variable from which her cURL request reads its access token, overrides Workload Identity Federation settings. Federation is the setup in which a workload's identity token is exchanged for a Claude API access token.

She should remove the export from the profile and set `ANTHROPIC_AUTH_TOKEN` only in the shell where she runs the cURL request, for example one that creates a Claude Managed Agents (beta) session for a self-hosted environment. The variable then no longer overrides the federation settings of her other processes.